Luis finished his interview about the consumer clinic between two meetings and wants a quick check that everything he said was captured, without reading the whole file. The `/legal-clinic:build-guide` skill (legal-clinic plugin, Anthropic's claude-for-legal repository) shows a brief confirmation after writing the practice-area guide:

```markdown
**Guide written.** `[practice-area]` is now configured:

- Intake: [N] custom questions, [N] red flags, [N] refer-out criteria
- Pedagogy: [posture default], with overrides for [list if any]
- Review gates: [summary of what routes to supervisor vs. student]
- Cross-plugin: [N] skills wired in
```

From those four lines Luis can compare the counts of intake questions, red flags and refer-out criteria with what he dictated. He can also confirm the default pedagogy posture (`assist`, `guide` or `teach`) and its overrides, see which work routes to him and which to students, and check how many skills from other plugins were wired in.